Handing out and tracking keys is the chore that Omar, an identity administrator at a software consultancy, hopes to skip. His engineers already log in to everything with their work accounts, and he wants the same for Claude Code, whose requests pass through the firm's LLM gateway on their way to the model provider.

The Claude Code setting `inferenceIdpOidc` lets developers sign in with their company accounts. It requires Claude Code v2.1.347 or later. It applies when two more conditions hold: Omar distributes the configuration through managed settings, and his gateway accepts tokens from the company's identity provider.

When developers sign in this way, they don't need `apiKeyHelper`, `ANTHROPIC_AUTH_TOKEN` or `ANTHROPIC_API_KEY`, and Omar issues just one gateway key to test the gateway with.